Linked billing, in beta on the Claude API, lets a product's customers pay for Claude usage through their own Claude organization, and it places a condition on how the developer's organization is billed. That organization must pay Anthropic directly for its API usage. Prepaid credits qualify, and so does invoiced billing. An organization that is billed through a cloud marketplace can't use Linked billing to bill its customers.